The response to deleting a Managed Agents session resource through the Claude API (beta) shows the same ID twice:

```json
{
  "id": "sesrsc_011CZkZBJq5dWxk9fVLNcPht",
  "session_resource_id": "sesrsc_011CZkZBJq5dWxk9fVLNcPht",
  "type": "session_resource_deleted"
}
```

The two values always match. The one to rely on is `session_resource_id`, since the other copy, `id`, is the deprecated field of the `BetaManagedAgentsDeleteSessionResource` object.